Anyone wanting to see finished code for the "Ship Your First Managed Agent" workshop can open the reference implementation, `solutions/agent.py`. The unfinished stubs that Claude Code fills in live in `agent.py`, and headless checking of each part against the live API is done by `check.py`. Instructions for Claude Code are written in `CLAUDE.md`, with an identical set for other coding agents in `AGENTS.md`. The two skills, `incident-triage-runbook` and `postmortem-report`, are found in `skills/`.